# Pairing session: which secret should the nightly job hold?

Two engineers are wiring a scheduled job to the Usage and Cost Analytics API, the beta API that reports an organization's historical Claude token usage and cost.

**Ines:** The company is on the claude.ai Team plan. Can I pull an admin credential from there?

**Tomas:** No. Team plan organizations have no access to the Admin API. We also have a Claude Console organization, though, and the Admin API works with that one.

**Ines:** Would my own Console login do for a prototype? It's an individual account.

**Tomas:** An individual account can't create an Admin API key. You would first have to set up an organization on the Organization settings page, `platform.claude.com/settings/organization`. Use the company's organization. It accepts a Console Admin API key or another Admin API credential, for example an access token with the `org:admin` scope.

**Ines:** The provisioning script already has an Admin API key. I could borrow it.

**Tomas:** Give the job a key that belongs to it alone. Put that key in the secrets manager and rotate it regularly.

**Ines:** Rotation reminders get snoozed around here.

**Tomas:** Then set a key expiration while you create the Console Admin API key. That enforces the rotation.

**Ines:** It's still a secret that sits somewhere for weeks.

**Tomas:** We can avoid having one. In a Console organization, a Workload Identity Federation rule with the `org:admin` scope can stand in for the key. The job receives short-lived tokens, so no long-lived key exists that could leak.

**Ines:** So it's either a dedicated, expiring key in the secrets manager, or federation.

**Tomas:** Yes, and both go through the Console organization, not the Team plan.